**Where to find reference skills for building MCP servers**

Someone who wants a coding agent to be guided through designing a Model Context Protocol (MCP) server can use three reference agent skills (instruction sets for AI coding assistants) that are built to work together. Their names are `build-mcp-server`, `build-mcp-app` and `build-mcpb`. All three come in one plugin, kept on GitHub in the `anthropics/claude-plugins-official` repository under the name `mcp-server-dev`.